`has_more` and `next_page` are the pagination fields in a raw response from Claude Platform's Usage and Cost Analytics API (beta). They sit beside `data`, which holds the rows, and `data_refreshed_at`.

```json
{
  "has_more": true,
  "next_page": "page_V2mQ4dkt9HcbX3pLr...",
  "data_refreshed_at": "2026-09-18T16:02:11Z"
}
```

The excerpt above leaves out `data`. The SDK and the `ant` CLI fetch the remaining pages as the results are read, so for their users `limit` determines only how large each page is and doesn't cap the total number of rows.